Casting strings to numbers and checking for "yes" or "no" takes up much of a PHP gym-membership site's code, which has Claude read sign-up messages. The developer also maintains a JSON schema by hand.

For structured outputs, the Claude PHP SDK infers that schema from native PHP 8 property types. A `string` maps to `"string"`, `int` to `"integer"`, `float` to `"number"`, `bool` to `"boolean"` and `array` to `"array"`. A property typed as a class implementing `StructuredOutputModel` becomes a nested object.

```php
use Anthropic\Lib\Concerns\StructuredOutputModelTrait;
use Anthropic\Lib\Contracts\StructuredOutputModel;

class Signup implements StructuredOutputModel
{
    use StructuredOutputModelTrait;

    public string $plan;
    public int $months;
    public float $monthlyFee;
    public bool $wantsTrainer;
}
```

All four properties are required because none is nullable; `?type` marks an optional field. Arrays of scalars get no `items` schema.